**The fetcher only returns short summaries. Doesn't that strip out malicious page text?**

We use the three-agent layout on Claude Managed Agents: a lead that assigns tasks, a fetcher that reads the web, and a writer that changes files and records.

**Answer:** Short does not mean clean. You set the result format in the fetcher's system prompt, but the results are still built from untrusted pages, and the lead can relay their text to the writer. For that reason, the writer's tools should stay on the `auto` or `always_ask` permission policy.

Data can travel outward too. In Managed Agents (beta), the fetcher can still send some of what it reads to sites on its `web_fetch` list, and to the search provider through its queries.